The macOS Video SDK is meant for native desktop apps with custom session windows, according to the Zoom plugin's `build-zoom-video-sdk-app` skill in anthropics/knowledge-work-plugins. The same skill describes the Unity Video SDK as a wrapper that provides game-engine integration and a scene-driven UX (user experience). These two Zoom Video SDK platforms have their guides at `macos/SKILL.md` and `unity/SKILL.md`.